**Every replica drops out at the same moment**

Oleksandr runs a Claude apps gateway on Kubernetes with several replicas. One night the database becomes unreachable, and all Claude Code traffic fails, including for developers who signed in hours earlier. His dashboard shows the liveness checks passing, which puzzles him.

The gateway exposes two probes. `GET /healthz` is the liveness probe, and it keeps passing throughout a Postgres outage. `GET /readyz` is the readiness probe, which verifies that the store is reachable. By default it reports not-ready as soon as Postgres is unreachable, so every replica fails its readiness check at once.

In Oleksandr's cluster, traffic reaches only replicas that pass that check. All traffic therefore fails until Postgres recovers, including inference that the gateway could still serve. To ride out short outages, he can set a readiness grace period with `store.readiness_grace_seconds`, which needs Claude Code v2.1.282 or later on the gateway server.